Four tools at a regional newspaper each use a different Claude model: a headline drafter, an archive summarizer, a crossword-clue writer and a reader Q&A bot. The platform engineer wants refused requests retried automatically on another model and needs to check each tool's model ID first.

The feature is server-side fallback, which retries a refused request on another model and returns one response. It supports ten models in four families:

| Family | Model IDs |
| --- | --- |
| Fable | `claude-fable-5-2`, `claude-fable-5-1`, `claude-fable-5` |
| Mythos | `claude-mythos-5-2`, `claude-mythos-5-1` |
| Opus | `claude-opus-5-6`, `claude-opus-5-5`, `claude-opus-5` |
| Sonnet | `claude-sonnet-5-6`, `claude-sonnet-5-5` |

She compares exact IDs, since support is listed per version and not per family. Server-side fallback is in beta on the Claude API and on Claude Models on Google Cloud (Anthropic managed), and its beta header is `server-side-fallback-2026-07-01`.